**I'm a freelancer comparing bookkeeping tools. Is SuperBooks basically just an invoicing app?**

No, invoicing is only one part of it. SuperBooks, the bookkeeping product for freelancers and small teams listed in the Claude marketplace, describes a wider set of features. It handles bank transactions and sorts them with AI categorisation. It keeps invoices and customers. Receipts and paperwork go into a receipt inbox and a document vault. A time tracker and financial reports are included too. So alongside billing clients, SuperBooks covers transactions, documents, tracked time and reporting.